**We switched a few self-hosted runners to register directly with Anthropic. Their Claude Code sessions still go through the Agent Proxy, so it still controls where they send data, right?**

Don't count on that. A runner that registers directly needs direct access to the Anthropic API, so your runner egress rule has to allow that route. A Claude Code session can call the Anthropic API without the self-hosted Agent Proxy (public beta) anywhere the egress rule permits it, and a directly registered runner is one such place. For as long as that access stays open, the proxy is not a dependable limit on where sessions send data. Keep runners registering through the proxy where you can, and use direct registration only when a runner needs it.